**Q: I've been pasting my JSON schema into the user message when calling Claude. A coworker says that isn't how structured outputs work. What should the body look like?**

Your coworker is right. Structured outputs, which make Claude's response follow a JSON schema, take the schema from a dedicated field of the Messages API request (`POST https://api.anthropic.com/v1/messages`). That field is `output_config.format`, an object with `type` set to `"json_schema"` and your raw schema under `schema`:

```json
{
  "model": "claude-opus-5-6",
  "max_tokens": 1024,
  "messages": [
    {"role": "user", "content": "Who signed this note? Thanks, Maria Lopez"}
  ],
  "output_config": {
    "format": {
      "type": "json_schema",
      "schema": {
        "type": "object",
        "properties": {"name": {"type": "string"}},
        "required": ["name"],
        "additionalProperties": false
      }
    }
  }
}
```

The `additionalProperties: false` line is needed on every object in the schema, and unsupported JSON Schema features return a 400 error.